Cheaper tickets and higher accuracy came together for Claude Opus 5 in a support-desk evaluation by Anthropic, and the accuracy gain was larger than noise. The baseline was a set of prompts written for Claude Opus 4.8, which had raised per-ticket cost on the newer model while leaving accuracy flat. The improvement over that baseline came from passing the same prompts through the prompt audit, Claude Code's `/claude-api prompt-audit` command.